A team that rotates secrets in a vault can keep its Claude Managed Agents environment key there when running sandboxes on Kubernetes. In place of `kubectl create secret`, a tool such as the External Secrets Operator syncs a Secret containing `ANTHROPIC_ENVIRONMENT_KEY`, `ANTHROPIC_ENVIRONMENT_ID` and `ANTHROPIC_BASE_URL` into the namespace. A rotated key does not reach the dispatcher until it restarts, because the key is read at startup. This works because the `cma-sandboxes` chart takes just the Secret's name, through `environment.secretName`.